**After I archive a federation rule, do I just get an empty "OK," or is there something useful to log?**

You get the rule itself. A successful (200) call to the Claude API's Archive Federation Rule endpoint returns the `FederationRule` object, which has `"type": "federation_rule"` and an `id` like `fdrl_01SDCCSbTxrXDpWc1phhtcfK`. For logging the archive, `archived_at` and `archived_by_actor_id` are the obvious fields. The object also includes `name`, `description`, `issuer_id`, `issuer_name`, `oauth_scope`, `token_lifetime_seconds`, `applies_to_all_workspaces`, `attributes`, `match` and `target`. An excerpt:

```json
{
  "id": "fdrl_01SDCCSbTxrXDpWc1phhtcfK",
  "archived_at": "2019-12-27T18:11:19.117Z",
  "name": "prod-deploy-pipeline",
  "type": "federation_rule"
}
```